An inventory of secrets at a solar-panel installer turns up four admin keys for its Claude Console organization: one in a scheduled job that maintains the permitted networks, and three from projects that ended long ago. The developer wants fewer stored keys that reach the IP allowlist through the Admin API (beta, header `anthropic-beta: admin-ip-allowlist-2026-10-22`).

For the scheduled job, the question is whether its platform has an identity provider. If so, in a Claude Console organization the job can use a short-lived token through WIF in place of a stored key.

Any key that remains belongs in a secrets manager and should be deleted once it is no longer used. That applies to Console Admin API keys created before the company started using this API, so the three old keys go too. In a Console organization, replacing the list takes an access token.